The pinned reference `{type: "agent", id, version}` is a form of the `agent` parameter on Managed Agents (beta) session create, and it runs the specific agent version that it names. Its counterpart is the bare ID string, which carries no version and runs the agent's latest one. A third form, `agent_with_overrides`, changes selected fields for one session.

```python
# client.beta.sessions.create arguments
agent={"type": "agent", "id": "agent_abc123", "version": 2}  # pinned
agent="agent_abc123"                                         # latest version
```